To disable the direct link to a chat shared from a Claude project (Team or Enterprise plans), a user switches the visibility dropdown from "Shared" to "Private." A different need arises when the conversation has continued, since messages sent after sharing stay out of the shared snapshot by default. Those are brought in with "Update," found beside "New messages since last shared." Both controls are in the chat's "Share" menu.